**Q: Python Claude Agent SDK. What options do I set to make the agent's file edits reversible?**

A: Turn on file checkpointing through `ClaudeAgentOptions`:

```python
from claude_agent_sdk import ClaudeAgentOptions

options = ClaudeAgentOptions(
    enable_file_checkpointing=True,
    permission_mode="acceptEdits",
    extra_args={"replay-user-messages": None},
)
```

`enable_file_checkpointing=True` is the setting that tracks file changes so they can be rewound with `rewind_files()`. `permission_mode="acceptEdits"` approves file edits without prompting. The `replay-user-messages` extra argument puts user message UUIDs in the response stream, and you need one of those UUIDs as the restore point. Pass `options` to `ClaudeSDKClient`.

Tracking covers changes made through the Write, Edit and NotebookEdit tools. A rewind doesn't undo what a Bash command did to a file unless the main conversation had already edited that file with a tool such as Write or Edit.